When a discounted cash flow valuation needs a current share price, a beta, or debt and cash figures, Claude may turn to web search or fetch, but that route sits last in a three-level ranking of data sources. Above it are the historical financials a user supplies. At the top are MCP servers carrying structured financial data from providers such as Daloopa, a tier that applies only if such servers are configured. This ranking comes from the data retrieval step of dcf-model, a skill in the model-builder plugin of the anthropics/financial-services repository on GitHub.